Miriam runs operations for a network of physical therapy clinics. Her staff handle protected health information (PHI), and she has been asked which Claude setting applies to an organization like hers. She assumed each employee would switch something on in a personal account.

The setting she is looking for is the unified HIPAA configuration, and it works at the organization level. It is an organization setting on Claude Enterprise plans, meant for organizations that meet two conditions: they handle PHI, and they have a Business Associate Agreement (BAA) with Anthropic. Miriam therefore needs to confirm that her clinics are on Claude Enterprise and that the BAA is in place. The Primary Owner of the Claude organization is the person who applies the configuration, and the support article "Unified Claude Coverage for HIPAA customers" explains what the BAA covers and how to apply it.